The infringement-triage skill in Anthropic's ip-legal plugin (claude-for-legal repository) limits what Claude does with trade-secret protection measures such as NDAs, access controls and marking. Claude is told to flag which measures are in place and which are missing. It is not to rule on whether they were adequate. In the skill's words, "*Reasonable* is fact-specific; the triage does not decide whether the measures were reasonable — it lists them."